**I figured AI Fluency for students would teach me all the basics from scratch, so I can skip the other AI Fluency course, right?**

Not if you want a deep grasp of the basics. AI Fluency for students, on Claude Academy, covers the foundational AI Fluency concepts only lightly. Its opening section is a summary of Delegation, Description, Discernment, and Diligence (the 4D Framework) applied to student contexts. For deeper understanding, participants should complete the course AI Fluency: Framework & Foundations before they begin the student-focused curriculum. The suggested order is therefore Framework & Foundations first and AI Fluency for students second.